"Set benchmarks for the progress that matters to you" is a part of Claude Academy's AI Fluency for Scientists (beta) course. It recommends building your own benchmark because new models come out often and their public scores say little about your own work. The benchmark is a repeatable way to measure whether AI is improving at the tasks you care about. It tells you in minutes whether a new model is better, and you decide in advance what you will do when it is.